Raw HTML should never be pasted into a social post made from a Shopify product. When Claude needs material for the benefit line of such a post, it is instructed to take the text from the product's `body_html` field and remove the tags first. The rule appears in the table of Shopify fields in the social-content-engine skill, one of the skills in Anthropic's small-business plugin on GitHub.